How capable the executing model is decides whether advice from another model is worth buying. An executor beneath the lead's tier can gain enough for the advisor to pay, but only as far down as a floor. A developer trimming the cost of a Claude-powered app against an eval, whose executor is truly weak, therefore has grounds to preflight a team of models at Step 6 of the search. This is the weak-executor case among the documented exceptions for multi-model topologies.